**My sister emailed me a Claude gift subscription. I've never used Claude before, so what do I actually do with this email?**

Open the gift email, or the gift link if she sent one of those, in a web browser and click "Redeem your gift." Claude then asks you to sign in. Since you don't have a Claude account yet, create a new one at that point; people who already have an account just sign in to it. The last step is to confirm the redemption. Do all of this on the web, because Claude gift subscriptions can't be redeemed in the mobile app. As a new user, you get your account upgraded to the gifted plan immediately.